Submitting a plugin in the developer portal at claude.ai/directory/manage is the route into Anthropic's directory, where claude.ai and Cowork users look for plugins and connectors. It is not a route into Anthropic's official marketplace for Claude Code plugins. That marketplace, named `claude-plugins-official`, accepts no submissions by way of the directory portal.